**Replacing null checks with `isPresent()` in Java SDK v3**

Several getters in v2 of the Claude API Java SDK signaled a missing value with `null`. Version 3 wraps those results in an `Optional`, so a `!= null` test turns into `isPresent()`. Look for calls to `HttpRequest.body()`, `CredentialSource.detail()`, `McpResourceFile.filename()` and `mimeType()`, and `BedrockBackend.apiKey()` and `awsCredentialsProvider()`. The credential getters of `AnthropicBackend`, `apiKey()` and `authToken()`, follow the pattern too and yield `Optional<String>`.

```java
// v2
String filename = file.filename();
if (filename != null) {}

// v3
Optional<String> filename = file.filename();
if (filename.isPresent()) {}
```